One setting opens more directories and another blocks changes: that is how file-tool access is shaped when Claude Managed Agents executes tools in a sandbox you host. To let `read`, `write`, `edit`, `glob` and `grep` go beyond the working directory, add the directory to `allowed_roots` (`allowedRoots` / `AllowedRoots`). To have `write` and `edit` refuse everything beneath a directory, put it in `read_only_roots` (`readOnlyRoots` / `ReadOnlyRoots`). These are options of the SDK's `AgentToolContext`, and the `bash` tool is not restricted by them.